**Reading a log: what status events do and don't tell you**

Below is a stream captured from a Claude Managed Agents (beta) session with async tools, the setting under which the agent keeps working while tool calls are open. `E1` is the ID of the call's event, and the client sent both `user` events.

```text
1  agent.custom_tool_use      E1, deploy
2  session.status_idle        requires_action, event_ids: [E1]
3  session.status_running
4  user.message               "While that runs, draft the release note."
5  agent.message              the draft
6  session.status_idle        requires_action, event_ids: [E1]
7  session.status_running
8  user.custom_tool_result    E1
9  agent.message              the outcome of the deploy
10 session.status_idle        end_turn
```

**Line 1 is the trigger.** The client starts the deploy here and nowhere else.

**Lines 2 and 6 name the same call.** Each appears because nothing else was running while the client's tool worked. The deploy was already under way, so the client ignores both. Treating them as instructions would repeat a deploy that should run once.

**Lines 2 and 6 might be absent.** Had other work kept the session `running`, no idle event for `E1` would necessarily have arrived, and the same is true of a webhook for the call.

**Line 5 precedes line 8 in this run only.** Different orders are equally valid, so client logic can't assume that the reply beats the result.

**Lines 3 and 7 say less than they seem to.** A `running` session isn't evidence of an active agent. After a model refusal or an error, the agent can stop while the scripts that it wrote to make tool calls remain open, and those scripts can hold the session in `running`.